**Q: My header script for a project `.mcp.json` server finds `MY_REGISTRY_TOKEN` empty, and the server URL it receives says `REDACTED`. I was going to pull the token out of the URL. What now?**

Both symptoms have one cause. Claude Code removes credential environment variables before it runs a `headersHelper` supplied by a repository or plugin, and `MY_REGISTRY_TOKEN` is one of them. The URL is no workaround: Claude Code passes the server's address to the helper in `CLAUDE_CODE_MCP_SERVER_URL`, and when the server's `url` carries the live value of a removed variable, that part is replaced with `REDACTED`.

Have the script read its credential from a file or a credential store instead, then print its headers to stdout as a JSON object of string key-value pairs.